Suppose a discounted cash flow model has a base WACC (its discount rate) of 9.0% and base terminal growth of 3.0%. With 0.5-point steps, the sensitivity rows run 8.0%, 8.5%, 9.0%, 9.5% and 10.0%, and the columns run 2.0%, 2.5%, 3.0%, 3.5% and 4.0%. Five values on each axis, an odd number, ensure that the grid has a center where the base case falls. The general rule is `axis_values = [base - 2*step, base - step, base, base + step, base + 2*step]`, given with this illustration in the dcf-model skill of Anthropic's anthropics/financial-services GitHub repository.